**Q: The Claude Code debug log says a skill `registers none of its hooks`. It comes from a plugin I didn't write. What now?**

That message means the skill went past the hook limit for its source. In Claude Code v2.1.304 or later, the skills from one source (your project, your personal skills folder, or one plugin) can register at most 1,024 hooks per session, with matchers totaling at most 16,384 characters.

The lasting fix is to declare fewer hooks or shorter matchers, either in that skill or in other skills from the same source, and then start a new session. Since these skills aren't yours to edit, ask their author for that change. Until it arrives, start a new session and invoke the skill you need before any other skill from its source.